The `amount` key under `max_list_cost` carries the cap of a Claude Managed Agents session budget, the hard ceiling on a session's list-price spend. It must be an integer number of cents written as a string, greater than zero and free of leading zeros. `"50"` is fifty cents, `"500"` is $5 and `"2500"` is $25.00. A decimal form such as `"25.00"` is rejected. The value is a string so that float rounding is never applied to it.